Expedited review is available to some Specification Enhancement Proposals (SEPs), the proposals through which the Model Context Protocol (MCP) is changed. What qualifies a SEP for it is being inside one of the project's priority areas. For this reason, anyone with an idea for a protocol change should compare it with the project's current focus before going further, and both the focus and the priority areas are found on the MCP roadmap.